The Sandstone connector limits Claude's view to what the connected user can already see in Sandstone, a system that organizes the work of legal departments. Within that boundary, Claude can look up six kinds of records: requests, tasks, documents, companies, people and teams. Anything in Sandstone that the user cannot see is also hidden from Claude.